**Q: I expected `new Anthropic(...)` in the constructor of the TypeScript MCP client example, but it isn't there. When does the Anthropic client get created?**

Only when it is first needed. The TypeScript "Build an MCP client" tutorial for the Model Context Protocol (MCP) initializes the Anthropic client lazily, through a getter on its `MCPClient` class:

```typescript
private _anthropic: Anthropic | null = null;

private get anthropic(): Anthropic {
  // Lazy-initialize Anthropic client when needed
  return (this._anthropic ??= new Anthropic({
    apiKey: process.env.ANTHROPIC_API_KEY,
  }));
}
```

The `_anthropic` field starts as `null`. The first time code reads `this.anthropic`, the `??=` operator builds the client with the key from `process.env.ANTHROPIC_API_KEY` and stores it. Later reads return the stored instance. The constructor creates only the MCP `Client`. `Anthropic` is imported from `"@anthropic-ai/sdk"`.